**How pr-review-crew rates risk and reports its results**

Once its Claude agents have reviewed a pull request, the pr-review-crew quickstart has several outputs to handle. It writes a comment and a `report.json` file, it governs how fixes go out, and it decides what carries over when a later push arrives. Those concerns belong to `report.py`, `land.py` and `earlier.py`. A separate question is how risky the pull request is and how many people approve it, and the risk tier and that count come from `triage.py`.